Cyber Productization is the area of Anthropic's Verification Portal where an organization approved for the Cyber Verification Program (CVP) applies for external use, meaning a managed service or constrained product for customers. First review the Anthropic Cyber Defender Program Requirements that apply to the offering and access tier. Then open Cyber Productization, select "Register an offering," complete the form, confirm the terms, accept the Anthropic Cyber Defender Partner Addendum, and submit. A submitted application can't be edited or withdrawn. Each additional service or product needs the same steps repeated.